**How many buckets and KMS keys for three Anthropic organizations in a shared AWS account?**

*Counting resources for our EFS storage.*

You need at least three buckets and three KMS keys. Several Anthropic organizations can share one AWS account for the customer-owned storage that Enterprise Frontier Safeguards (EFS, in beta) requires. Inside that account, each organization needs a bucket of its own, with its own KMS key.

Decide which bucket belongs to which organization before anyone uses one, because using a bucket ties it to one organization. Since all three buckets are in the same AWS account, each of them also needs its own CloudFormation stack or its own Terraform folder.